A rollback of self-hosted Claude Managed Agents returns a deployment from its new release to the old release, meaning the one that ran before the upgrade. It is meant for cases where an upgrade causes a problem that you can't fix. A failed upgrade is a different situation: troubleshoot the upgrade first, because you might still be able to finish it.